The Google Search Console by PaidSync.ai plugin has skills covering four areas, according to its listing in the Claude marketplace. They look at why pages are not on Google, and they identify which queries and pages are losing clicks. They also find pages that earn too few clicks for their rankings, with fixes for titles and descriptions. The fourth area is a check of the site's sitemap and robots.txt.